Writing organic LinkedIn content involves many formats: editorial planning, thought leadership, tutorials, case studies, launches, carousels, media, polls and analytics. One Claude marketplace plugin groups 12 skills that span those nine areas. Its name on claude.com is LinkedIn Posts Skills - Automations.app, and its scope is organic posts.